**I assume the read-only service account calls in the Claude API, such as list and get, accept an Admin API key, and only the calls that change something need OAuth. Correct?**

No, the reads have the same requirement as the writes. Every endpoint under `/v1/organizations/service_accounts` in the Claude API's beta Organization endpoints requires an OAuth access token with the `org:admin` scope, and none of them accepts an Admin API key. That covers creating, listing, getting, updating and archiving service accounts, as well as adding, listing and removing a service account's workspaces.

The token can come from a workload identity federation rule or from this login command:

```
ant auth login --scope org:admin
```